**Timeline: one Claude Platform workspace as seen in the compliance activity feed**

A team runs a project in its own workspace for one quarter. This timeline follows the types that the Claude Compliance API would list at `GET /v1/compliance/activities`.

*Week 1.* The workspace is made, logged as `platform_workspace_created`. A service account for the team's jobs follows (`platform_service_account_created`) and joins the workspace (`platform_service_account_workspace_member_added`).

*Week 2.* An administrator attaches External Storage, logged as `platform_workspace_external_storage_attached`. Once that takes effect, the storage's bucket is where the workspace's retained prompts and completions go.

*Week 5.* The service account gets a different role in the workspace, which is `platform_service_account_workspace_member_updated`. An edit to the account itself would be `platform_service_account_updated`.

*Week 7.* Two settings change. Toggling Anthropic human review, in either direction, yields `platform_workspace_anthropic_human_review_updated`. Turning off the workspace's zero data retention override yields `platform_workspace_inference_data_retention_disabled`.

*Week 10.* A manager reviews consumption. Viewing the Claude Code usage report is recorded as `platform_usage_report_claude_code_viewed`, and viewing the messages usage report as `platform_usage_report_messages_viewed`.

*Week 13.* The project ends. The service account is taken out of the workspace (`platform_service_account_workspace_member_removed`) and archived (`platform_service_account_archived`). The workspace is archived too (`platform_workspace_archived`). Archiving detaches External Storage, which is recorded as `platform_workspace_external_storage_detached`. The same type would have appeared earlier if an update had cleared the workspace's storage or changed it.